**Q: I already saved an SSH connection in Claude Desktop. Can I change where it creates worktrees on the remote machine without starting over?**

Yes, you can edit the existing connection. In the **Code** tab's environment selector (tooltip **Runs on** or **Environment**), hover over the connection under **SSH** or **Other machines** and click the gear icon. If **Edit connection…** appears, select it. Enter a folder on the remote machine in the **Worktree folder** field, for example `~/worktrees`, and select **Save changes**.

There are two exceptions. When the remote machine runs Windows, or when your organization restricts which folders sessions may use, Claude Desktop keeps worktrees inside the project folder.